An on-premise data center can run the Claude Managed Agents API, its agent loop, its storage, and the isolated workspaces for agent tools, and so can your own cloud account. Only the model stays elsewhere, either at Anthropic or at a provider that you pick. Anthropic calls this option self-hosted Claude Managed Agents. To obtain it, contact your Anthropic account team and ask for access.